**Q: We keep configuration in version control and apply it by script. Can I push Claude Enterprise custom role definitions that way?**

You can export them, but you cannot push them. The Admin API offers three custom-role endpoints for Claude Enterprise (claude.ai) organizations, and all three are reads:

```
GET /v1/organizations/rbac_roles
GET /v1/organizations/rbac_roles/{rbac_role_id}
GET /v1/organizations/rbac_roles/{rbac_role_id}/permissions
```

The first lists the organization's custom roles, the second returns a single role, and the third returns the permissions that the role grants. They accept an Enterprise Admin API key with the `read:members` scope.

The API cannot change a custom role, and it cannot change which groups a role is attached to. Both are managed in claude.ai organization settings at https://claude.ai/admin-settings. A script can record the current roles and permissions, while the edits happen in those settings.